Someone who wants to know what was decided, who said what, or what last week's meetings produced can put the question to Claude without relying on exact wording. The search runs by meaning across the person's entire history of Bota recordings, and Claude replies along with the recording the answer was drawn from. This is how the Claude marketplace listing describes the Bota plugin.